Submitting more specific searches is one fix for slow or incomplete Claude Code search results on WSL. The idea is to name a directory or a file type in your request so that fewer files get searched. Two example prompts show the pattern: "Search for JWT validation logic in the auth-service package" limits the search to one package, and "Find use of md5 hash in JS files" limits it to one file type.